**Claude returned three browser calls in one response, and the last one clicked "Accept terms" before my approval dialog fired. What did I get wrong?**

The check is in the wrong spot. One turn from Claude's browser use tool can carry several calls, so the human-confirmation step has to live in your executor (the code that runs the calls) and run before each individual call. Placed there, it would have paused ahead of that third click.

Accepting terms is one of the things a person should confirm. The gate should cover consequential actions and anything that requires affirmative consent: purchasing, modifying accounts, messaging, and accepting terms.